A data-cleaning agent for a retail analytics product keeps losing its place. Claude asks to change into a folder, and the next command lands back in the original directory. The developer's code launches a fresh shell for every command.

Claude's bash tool (`bash_20250124`) expects the application to hold a persistent session: a single bash process that stays alive and receives all commands. State such as the working directory then survives from call to call. In Python, start it once with pipes for input and output, in text mode:

```python
import subprocess

process = subprocess.Popen(
    ["/bin/bash"],
    stdin=subprocess.PIPE,
    stdout=subprocess.PIPE,
    text=True,
)
```

Write each requested command to `process.stdin` and read results from `process.stdout`. A quick check confirms the behavior: send `cd /tmp && pwd`, then send `pwd` separately, and the second command also prints `/tmp`.